**Q: Admin here. Our managed settings declare a Claude Code plugin marketplace, but a machine has it from a different source and says it "cannot be taken back." What blocks that?**

Two conditions do. One is that the source declared in managed settings is unreachable:

```
Marketplace "<name>", which managed settings declare, stands from another source and cannot be taken back while its declared source is unreachable
```

The other is that Claude Code can't read its list of installed plugins, `installed_plugins.json`:

```
The list of installed plugins (installed_plugins.json) could not be read, so marketplace "<name>", which managed settings declare, cannot be taken back from another source
```

Match the machine's message to one of these to learn which condition applies.